**Q: My Claude API key isn't tied to a single workspace. How do I say which one I mean in Python?**

Name the workspace in a header called `anthropic-workspace-id`. In the Anthropic Python SDK you supply it through the `default_headers` argument, a dictionary of headers, when you build the client:

```python
import anthropic

client = anthropic.Anthropic(default_headers={"anthropic-workspace-id": "wrkspc_..."})
```

Replace `wrkspc_...` with the ID of your workspace. This pattern is for a key that is not scoped to one workspace. The example passes no `api_key`, so the key itself is still picked up from the environment, for instance from `ANTHROPIC_API_KEY`.